Exploring the Anthropic CLI (`ant`) for the first time raises two questions: which resources exist, and which flags a given subcommand takes. The tool answers both from the shell. For the flags of, say, the command that lists a session's events, append `--help` to it. For the resources, run `ant --help`.

```sh
ant beta:sessions:events list --help
```